**New to this. How do I actually get my reserve files in front of Claude?**

You have two options for a reserve review like the one in Claude Academy's use case. The first is to drag the files into the conversation: the reserve workbook and the prior-year filing memo. The second is to give Claude access to the valuation folder in the Claude desktop app, so that it reads the workbook from there.

In the example, which runs in Claude Cowork, the context consists of the valuation folder, the Q1 reserve workbook for Personal Auto BI and the prior-year filing memo. The prompt then tells Claude to read the reserve workbook in the valuation folder and validate the formulas. Either route supplies the files for that first validation and comparison step.